A blank panel with no error message is what the Zoom client's embedded browser shows when a Zoom App is missing one piece of configuration, according to the Zoom Apps architecture guide in the Zoom plugin (anthropics/knowledge-work-plugins). The client will load a URL only if its domain has been listed for the app. That list, whose absence produces the empty panel, is the app's domain allowlist.